`--opt-in enabled`, passed to `put-trusted-access-program-account-enrollment` with the platform identifier, enrolls an AWS account in the Enterprise Frontier Safeguards (EFS) platform program on Amazon Bedrock. A company that serves Claude to end customers runs it after Anthropic approves its application. The account-level programs `anthropic-efs` (EFS) and `anthropic-edc` (Enterprise Data Controls) remain disabled.

```bash
aws bedrock put-trusted-access-program-account-enrollment \
  --program-identifier anthropic-efs-platform \
  --opt-in enabled \
  --region us-east-1
```